# Decision guide: Slack access for the daily-brief agent

The daily-brief quickstart in `anthropics/claude-quickstarts` is a Claude Managed Agents deployment that reads Slack source channels and posts a brief to one destination channel. Its Slack setup raises three questions.

**Are any source channels private?** If not, the app in `slack/manifest.yaml` needs no new scope: its two scopes are `channels:history` and `chat:write`. If so, add `groups:history` to the manifest, and read the README's security notes first.

**Which channels should the bot join?** Only the ones it needs. What restricts posting is membership, not scope: the bot token can post in every channel the bot belongs to, and that includes the source channels, since it must be a member to read them. The agent's run steps say to post only the brief and only to the destination, but the README is clear that this is a prompt rule.

**Are the source channels sensitive?** In that case the README recommends two Slack apps, stored as two vault credentials. One is read-only and serves the sources. The other has `chat:write` and is invited only to the destination channel.

These choices sit beside the project's network limits. `environment.yaml` allows the sandbox to reach `slack.com` and the GitHub MCP server and nothing else. `agent.md` turns off `web_search` and `web_fetch`, because those tools run outside the sandbox and the allowlist does not apply to them. According to the README, that combination leaves injected text no route out except the destination channel.